**A tag report that fails from the parent organization**

Picture an administrator at a parent organization who adds a project tag filter to a Usage and Cost Analytics API request and receives `400`. The key is the cause. Project tag grouping and filtering (beta, header `analytics-usage-cost-2026-08-24`) isn't accepted with a parent organization's key. The administrator should send the request for each child organization instead, authenticated with that child organization's Analytics API key.